Replacing stored rows is the correct way to handle a repeat request for recent days from the Claude Enterprise Analytics API cost and usage reports. In a report grouped by `product`, some recent usage and cost first appears with `product: null`, meaning that no known product is attributed yet. A later data refresh moves it to a product. Overwriting your saved rows for those days removes the outdated null entries, whereas merging keeps them and can count one cost twice.